**First week with the Claude Tag API, mostly through the `ant` CLI. When a call fails, what do I look at first?**

Begin by installing the latest version of the `ant` CLI, or the latest SDK if you call the API that way. Then read the error itself. The Claude Tag API, a beta for Claude Enterprise organizations, uses the same standard error shape as the rest of the Claude API. Some HTTP statuses have more than one possible cause, and for those the response can include `error.details.error_code`, which tells you which cause applies. For example, `api_key_scope_missing` is one of the codes that come with a `403`. The field isn't always present. When it's missing, let the HTTP status decide how you handle the failure.